**Briefing: The Justworks Official MCP Server in the Claude marketplace**

*What it is.* The Justworks Official MCP Server is a listing in the Claude marketplace. It connects a Justworks account to Claude so that a company's HR data can be reached from within Claude. The listing's one-line description reads "Access your company, employee, payroll, and time data," and the page carries an Add to Claude button.

*Who it is for.* The listing says the server is "Built for HR professionals who need their tools to work where they already are." It names three activities for these users: asking questions in plain language, running reports and pulling team data.

*What data it reaches.* According to the listing, HR admins gain access to five kinds of records:

- member rosters
- payroll history
- paystubs
- time-off balances and requests
- deduction information

*Company and account tools.* The server offers 24 tools, which are the named operations shown on its listing. Five of them concern the company or the account as a whole:

- `get_company`
- `get_company_business_info`
- `list_company_custom_fields`
- `list_subscriptions`
- `get_session`

All five begin with `get_` or `list_`. The other 19 tools deal with members, health enrollments, payrolls, paystubs, fees, deductions and time off.